A team lead has to explain to his manager, in everyday words, what each requested permission lets the Zoom plugin for Claude do. The plugin's `zoom-mcp` skill describes each Zoom MCP scope, so he can translate them one by one.

`ai_companion:read:search` searches across Zoom Meeting, Zoom Chat and Zoom Doc and returns the most relevant results for the query. `meeting:read:search` allows searching and viewing meetings, while `meeting:read:assets` allows viewing a meeting's assets. Two scopes concern cloud recordings, and they differ: `cloud_recording:read:list_user_recordings` lists all cloud recordings for a user, and `cloud_recording:read:content` reads recording content. His summary notes that listing recordings and reading their content are separate scopes, and that the cross-product search over meetings, chat and docs has a scope of its own.